**A token request with no scope**

Leaving out a scope doesn't skip a check: the authorization server then decides whether the agent can have its default scope. When a scope is requested, the agent must be allowed to have it. The server must separately confirm that the agent can use the MCP server it asks for. In a self-hosted Claude Managed Agents deployment, users choose these values, which reach the server with each workload authorization grant as the `scope` and `resource` parameters.